Sofia, an IT administrator at a design agency, doesn't write application code but wants a single terminal command to confirm that her organization's registered encryption key works with Anthropic. She started drafting a JSON payload and couldn't think what to put in it.

No payload is needed. The Claude API's Validate External Key endpoint, which tests an external key config against the customer's KMS (key management service), takes a POST with an empty body, marked by `Content-Length: 0`. With the key's ID in `EXTERNAL_KEY_ID` and her Anthropic API key in `ANTHROPIC_API_KEY`, she runs:

```bash
curl https://api.anthropic.com/v1/organizations/external_keys/$EXTERNAL_KEY_ID/validate \
    -X POST \
    -H 'Content-Length: 0' \
    -H 'anthropic-version: 2026-10-21' \
    -H "Authorization: Bearer $ANTHROPIC_API_KEY"
```

The API key travels as a bearer token in the `Authorization` header. Sofia then reads `status` in the JSON reply, which is `"success"` or `"failure"`.